**Human spot-check: value and limit**

The human spot-check is the grader for Claude app outputs where even a rubric is hard to write, for example whether a legal brief demonstrates sound reasoning. A small curated subset of cases is graded by hand, and that handful may be worth more than a hundred model-graded examples. Its cost is frequency: relying on hand grading limits how often the eval can run, and that should be stated plainly when proposing it.